# Reference checklist: MCP settings where location decides the result

Three MCP settings for Claude Code and Claude Desktop accept a restrictive value more readily than a permissive one. Check these rules before you loosen a policy.

## `disableClaudeAiConnectors`
This Boolean turns off the claude.ai connectors that Claude Code fetches itself. A `true` in any settings file applies, so a project's `false` loses to a user's or an administrator's `true`.

## `disableDirectMcpSkills`
This managed-only Boolean governs skills from MCP servers other than claude.ai connectors.

- While unset, it leaves the skills off on cloud providers and for Team and Enterprise members who sign in to claude.ai with `/login`. For Team and Enterprise plans, the default becomes on starting January 21, 2027.
- With several managed sources, `false` goes in the highest-ranked one. Claude Code ignores a `false` in the Windows HKCU registry.
- On Team and Enterprise plans, `false` allows the skills, except for servers locked out with `strictPluginOnlyCustomization` or an ineligible organization. Other plans treat it as unset. On a cloud provider it works in Claude Code v2.1.347 or later; read the endpoint and compliance checks first.
- Anthropic doesn't scan these skills, and their instructions or code can cause Claude to take unintended actions, including through prompt injection. Use `false` only if you trust the servers your members add.

## `desktopMcpServersListScope`
In Claude Desktop v6.28899.2 or later, the value `"off"` limits checks of user-added servers to the `deniedMcpServers` list, in local Code tab sessions. Set it in server-managed settings or an MDM or OS-level policy. A managed settings file works only on a device with no such policy and no Claude Code value in the HKCU registry. Placed elsewhere, or with `managedSourcesBehavior` set to `"merge"` in any managed source, `"off"` can be read as `"all"`, which also applies the allowlist.